**Q: I've used plenty of allowlists where empty means deny everything. I assume an empty `only.tools` list in the Anthropic Terraform provider's `web_fetch` schema works that way for custom tool results?**

It doesn't, because an empty list is rejected. In the `anthropic_beta_agents` data source, `items.tools.agent_toolset_20260401.configs.web_fetch.url_sources.client_tool_results.only.tools` is a read-only list of the tools whose results contribute URLs that `web_fetch` may fetch. Its size runs from 1 to 128 entries, each with a different name. Allowing no tool's results is a separate option, "none", which is one of the four attributes of `client_tool_results` together with `all`, `except` and `only`.